Reviewing a draft trial plan, a medical writer wants to know where the enrollment numbers in the statistics chapter come from, so she can check them. In the clinical-trial-protocol skill from Anthropic's anthropics/healthcare repository, the answer is one file. The skill's Step 4 file, Clinical Protocol Operations and Statistics, tells Claude to use the sample size calculation results in this file throughout Section 9 (Statistical Considerations, about 600 lines):

```
waypoints/02_sample_size_calculation.json
```

For Section 9.2 (Sample Size Determination), the instruction is stricter: use the exact values from that file. Those results exist because Step 4 performs the sample size calculation before generating Section 9, asking the user for parameters and running `scripts/sample_size_calculator.py`. She can therefore compare figures such as `n_per_arm` and `n_total` in Section 9.2 directly with the calculation results.